MEDDIC is a sales qualification framework whose letters stand for Metrics, Economic Buyer, Decision Criteria, Decision Process, Identify Pain and Champion. Attention, an AI sales platform that uses Claude as its reasoning engine, evaluates sales calls against strict frameworks of this kind. Anthropic's case study sets two conditions on that evaluation: the platform must not hallucinate details, and it must not produce advice too generic to act on.